**Q: My understanding is that when a product-legal launch review tags a citation `[settled]`, I still have to check it, just with less urgency. Is that correct?**

Yes. In the launch-review skill of the product-legal plugin, from Anthropic's claude-for-legal repository, `[settled]` is one of three tiers for citations that come from model knowledge. It marks stable, well-known statutory and regulatory references that are unlikely to have changed. The skill's examples are FTC Act § 5, GDPR Art. 33 and CCPA § 1798.100. The skill says to verify such a reference before relying on it to clear a launch, but it gives that check lower priority.